A back-office developer has three rejected export requests on screen, each with a different GraphQL complaint about variables or arguments, and wants to know what to change.

The tres-report-create skill in the TRES Finance plugin for Claude Code includes an error-to-fix table, which its author says covers every failure mode seen against production. Three rows deal with GraphQL messages:

- `Variable '$X' of type 'A' used in position expecting type 'B'` means the declared type is wrong. Re-declare `$X` as `B` and re-validate.
- `Unknown argument 'X' on field 'Y'` means the filter isn't on this query. Switch to a query that exposes it, often `transaction`, or drop it.
- `Variable '$X' is never used` means a variable was declared with no matching argument. Make it a real argument on the query or remove it.